**How to Bring Files Within Reach of Rockhopper MCP**

Rockhopper MCP connects an AI assistant to a team's governed spreadsheets, presentations and documents. It operates on enrolled files, meaning files added to a Rockhopper workspace from Microsoft OneDrive, SharePoint or Google Drive. The tools that concern accounts, enrollment and search can be arranged in the following order.

1. **Link an account.** Each provider has three account-linking tools. For Microsoft they are `connect_microsoft`, `microsoft_link_status` and `disconnect_microsoft`. For Google they are `connect_google`, `google_link_status` and `disconnect_google`.

2. **Find and enroll the files.** Five tools cover finding and enrolling: `list_files`, `search_files`, `search_drive_files`, `list_unenrolled_files` and `enroll_file`. Enrollment matters because it is the condition under which Rockhopper MCP works on a file.

3. **Ask the assistant to search.** Once files are enrolled, the assistant can look for them in three ways: by file name, by the text of comments or by version notes. A user who has forgotten a spreadsheet's name but remembers a phrase from a colleague's comment can therefore still have the assistant look for it.

4. **Check the citation.** After searching, the assistant can cite the specific version, change or comment that it is drawing from, so the user can see what an answer rests on.

One restriction applies at every step: Rockhopper does not directly edit cell data or formulas.